Only one of the four current Claude models has adaptive thinking without the "always on" label, and it is also the cheapest, starting from $0.10 / $0.50 per million input / output tokens. The three always-on models double in price at each step: Claude Sonnet 5.6 at $2 / $10, Claude Opus 5.6 at $4 / $20 and Claude Fable 5.2 at $8 / $40. Context (1M tokens) and max output (128K) are equal throughout. The low-cost exception is Claude Haiku 5.5.